The founder of a small bookkeeping tool wants Terraform to define an agent, its environment and a memory store. She has several ways to sign in and can't tell which suit the job.

These are Claude Managed Agents resources (`anthropic_beta_agent`, `anthropic_beta_environment`, `anthropic_beta_memory_store`), and the beta Anthropic Terraform provider on the Claude API manages them with a credential that acts in one workspace. Four kinds qualify:

- a plain `ant auth login`, the preferred choice at a terminal;
- a Workload Identity Federation profile with the `workspace:developer` scope, suited to a pipeline;
- an API key scoped to a workspace;
- an unscoped API key (not an Admin API key) with `workspace_id` set in the provider block, from provider 0.2.0.

The two key options are fallbacks for when neither a login nor federation works.